`CLAUDE_RUNNER_POOL_ID` is one of four identity variables given to the `spawn-runner` hook in Claude Code self-hosted environments (public beta on Team and Enterprise plans); it is the `ccpool_...` ID of the environment the new runner should join. `CLAUDE_RUNNER_ACCOUNT_ID` is the tagged ID of the account that enqueued the session, for per-account routing, quota or chargeback, not deduplication. `CLAUDE_RUNNER_CORRELATION_ID` echoes the ID supplied at session create. `CLAUDE_RUNNER_ACCOUNT_EMAIL` is that account's email, which is personally identifiable information and should not be logged. The account and correlation values are empty when unavailable.